**Test plan for a client of the Compliance API user preferences endpoint**

These cases exercise code that calls `GET /v1/compliance/organizations/{org_uuid}/user_preferences`, the beta endpoint (Claude Enterprise organizations only) that lists the instructions current members saved for Claude. Each record carries `conversation_preferences` and `cowork_global_instructions`.

| # | Setup | Expected behavior |
| --- | --- | --- |
| 1 | The Compliance Access Key has only `read:compliance_org_data` | 403 Forbidden, because `read:compliance_user_data` is the required scope |
| 2 | No query parameters | First page of members who set at least one value, minus members whose instructions the endpoint withholds |
| 3 | A member filled in one setting only | The client accepts the fixture below |
| 4 | `include_unset=true` | All current members are listed, and unset or withheld values are `null` |
| 5 | 25 people to look up | The client sends three batches, since `user_ids[]` takes up to 10 IDs |
| 6 | `limit` omitted, then set high | The default is 20, and the client never asks for more than 100 |
| 7 | Page 2 drops `include_unset` or alters `user_ids[]` | 400 Bad Request |
| 8 | Empty `data` with a non-null `next_page` | The client requests again, sending the token untouched as `page` |
| 9 | `next_page` is `null` and `has_more` is `false` | The client stops |

Fixture for case 3:

```json
{
  "user": {
    "id": "user_01WxYzAbCdEfGhJkMnPqRsTu",
    "email_address": "priya@example.com"
  },
  "conversation_preferences": "Keep answers brief and cite sources.",
  "cowork_global_instructions": null
}
```

Run case 5 twice, once with `include_unset=true` and once without, because `user_ids[]` narrows either list. Add a variant of case 8 in which `data` is shorter than `limit` but not empty. A short page can also have more pages after it.